Mei has written a proxy rule to keep outside Claude for Government accounts off her health department's network, yet a test sign-in with a non-listed account goes straight through. Her gateway currently passes those HTTPS connections along without decrypting them, and the rule omits the department's custom address.

Both gaps matter for tenant restrictions, which depend on the proxy adding an `Anthropic-Allowed-Tenant-Ids` header. Claude for Government is served over HTTPS, so the appliance must perform TLS inspection for these hosts in order to add the header to the encrypted request. The rule also needs the right scope: it should apply to the Claude for Government domains provided during onboarding, plus the agency's own custom domain if it has one. A request that arrives without the header is not restricted, so Mei turns on inspection and lists every one of those hosts.